Ten working days after first learning of an unanticipated adverse device effect is the latest an investigator in an Investigational Device Exemption (IDE) study may report it, and the report should be made as soon as possible. It goes to two recipients, the sponsor and the reviewing Institutional Review Board (IRB). Such an effect could also count as a serious adverse event. The FDA clinical protocol template in Anthropic's clinical-trial-protocol skill cites the investigator's deadline as 21 CFR 812.150(a)(1).